**Why the Microsoft 365 account picker still appears (Claude Desktop on 3P)**

A Windows user in a third-party (3P) Claude Desktop deployment may be asked to pick an account even though the app is configured to use the Windows work account for Microsoft 365. Possible reasons include having disconnected Microsoft 365 on that device, using a personal or guest account, or a silent sign-in that failed. The setting involved is `microsoftAuthDefaultAccount` with the value `enabled` (version 2.26454.0 onward). An administrator who switches it back to `disabled` leaves everyone signed in.